In `model_id_overrides`, mapping a Claude API ID to the identical ID is the correct entry in one case. It applies to a self-hosted Claude Managed Agents server whose `inference.provider` is `vertex` (Claude Models on Google Cloud (Google managed)) or `foundry` (Microsoft Foundry), when the model is newer than the server's release and your account uses the model's Claude API ID. The model must still be added, so the ID goes on both sides of the mapping. Restart your servers afterward.